"My log file stays empty," says a research analyst who uses Claude Code with an MCP server called `brave-search`. She wanted a record of each call to that server, so she set a hook's matcher to `mcp__brave-search`. Claude uses the server's tools all day and the hook never fires.

The cause is how Claude Code evaluates the `matcher` field, the filter that decides when a hook runs. A value like `mcp__brave-search` or `mcp__memory` contains only exact-match characters, so it is compared as an exact string. MCP tools are named `mcp__<server>__<tool>`, so the bare server name equals no tool's name and matches nothing.

To cover every tool from one server, she must append `.*` to the server prefix, which turns the matcher into a regular expression:

```json
"matcher": "mcp__brave-search__.*"
```

The same form works for other servers: `mcp__memory__.*` matches all tools from the `memory` server.